**One scaffold on both the student page and the lesson plan**

So that teachers see the very organizer their students use, next to the reasoning behind it, a visual scaffold is registered once in `shared` and then pulled in with `from_shared`. A `fill_table` organizer qualifies, as does an annotation key, and each English language arts lesson needs a minimum of one on the student page. A companion rule covers pacing: the total time and the time for each part must be realistic, with no overloading. Both apply to all ELA lessons built by the Claude for Teachers skill `k12-lesson-plan-creation`.